**I have hundreds of tools. Do all the definitions have to sit in Claude's context?**

*We wrapped our whole internal API as tools for the Claude API, and honestly a typical request touches maybe three of them. Loading everything feels wasteful.*

Your setup is the case that the tool search tool serves. It is a server-side tool in the Claude API that lets Claude discover tools dynamically from a large library, so the full set of definitions does not have to be loaded into the context window. Claude finds what it needs on its own. The fit is an application with many tools where only a few are relevant to any given request, which matches a library of hundreds with about three used each time.